**Lab exercise: exploring the Messages API from the Claude Console**

*Goal:* compare settings on current models and learn to read what the Claude API sends back.

**Step 1. Open playground.** Go to platform.claude.com/playground. Playground replaced Workbench on August 18, 2026, and supports every Messages API parameter. Try one of its templates, such as web search or code execution, and study the two things displayed for the run: the full SDK request and the API response.

**Step 2. Climb the effort ladder.** Choose Claude Opus 5 (`claude-opus-5`) and submit one logic puzzle five times, at `low`, `medium`, `high`, `xhigh` and `max`. Since the model's release on July 24, 2026, effort has been the primary control for steering it. Reserve `max` for capability-critical work.

**Step 3. Predict a failure.** Write down what you expect from this fragment:

```json
{"model": "claude-opus-4-7", "speed": "fast"}
```

The answer is an error. Claude Opus 4.7 lost fast mode on July 24, 2026, and it does not drop to standard speed the way Claude Opus 4.6 does. The model itself stayed usable at standard speed, and Claude Opus 5 and Claude Opus 4.8 were the migration options for fast mode.

**Step 4. Check your workspace from code.** Run the request from step 1 in your own program and print the `anthropic-workspace-id` response header. Added on August 11, 2026, it holds the ID of the workspace to which your API key or access token resolved. Expect a value starting with `wrkspc_`, even when the workspace is your organization's default one.